**Q: My script builds system card links as name-then-version, the way `claude-sonnet-4-5-system-card` looks. Is that pattern right for Claude Sonnet 3.7 too? I need its safety information.**

The order is flipped for that model. The Claude Sonnet 3.7 System Card lives at https://www.anthropic.com/claude-3-7-sonnet-system-card, with the version (`3-7`) ahead of the model name (`sonnet`). Your template would produce a different address from the published one, so store this URL as an explicit exception. It is the document you want: a system card is Anthropic's detailed write-up of a model, and this one holds performance and safety details for Claude Sonnet 3.7.